Being listed under a project does not mean a session will be deleted with it. Sessions that predate an upgrade from a classic claude.ai project show up under the new project in Compliance API listings until that project is deleted, and they can still remain afterward. Claude Enterprise administrators meet this behavior when they remove an upgraded project in the new projects experience with the Delete project endpoint.